**Q: I've always scripted Claude organization management (members, workspaces, keys) with raw curl because the SDKs had nothing for it. Has that changed?**

It changed on August 26, 2026. The Admin API, which manages your organization, is now available in the `ant` CLI and in seven SDKs: Python, TypeScript, C#, Go, Java, PHP, and Ruby. In the SDKs, look under `client.beta.organization`.

The CLI and SDKs cover:

* organization info, members, and invites
* workspaces and workspace members
* API keys and rate limits
* service accounts
* workload identity federation issuers and rules
* customer-managed encryption keys

Your member, workspace, and key scripts all fall within that list. Keep curl for usage and cost reports and for the Claude Enterprise user-management and analytics endpoints, which stayed curl-only in that release.